An empty transaction list a full day after linking a bank to Claude leaves two choices: keep waiting for the bank, or link it once more and pick "Switch to the new link," which replaces the earlier sign-in, should Claude offer options. In the first few minutes, the likely explanation is that the new bank is still syncing. When the bank wants fresh authentication, "Sign in again" is the control to select. These are the fixes for missing transactions in Personal Finance, the US-only Claude beta for Pro, Max and Ultra subscribers.